**What column widths do I need for storing workflow run names and descriptions from Claude Managed Agents? Same for phases?**

Use 64 characters for `name` and 256 for `description`. The server shortens both fields to those lengths, and the same numbers apply to a workflow run and to each of its phases.

A workflow run is one execution of a program the agent wrote to coordinate many agents (dynamic workflows, currently in beta), and a phase is one stage of that run, such as "Read the contracts". A longer name or description reaches you already shortened, so a value of exactly 64 or 256 characters may have been cut. In the C# and Go SDKs the fields are `Name` and `Description`.